**Caching, streaming and thinking display: what they share**

Prompt caching, streaming and thinking display form one family of Claude API latency levers, called request and display settings. Their common aim is a shorter wait, or a shorter visible portion of the wait, with the model's abilities left as they were. The family is tested before the other two kinds of lever when nothing else sets an order. Its changes still need an eval run, since no kind of latency lever is excused from that check.